Two colleagues split the setup of a library's reading-recommendation service. One will register the notification URL for Claude Managed Agents in the Console on Monday, and the other plans to log in on Friday to copy the key that proves messages come from Anthropic.

The plan has a gap. The signing secret for a Managed Agents webhook endpoint is shown once, at creation, and must be stored then. It is a 32-byte secret with the prefix `whsec_`, used to verify the HMAC signature on every delivery.

Whoever creates the endpoint under Manage -> Webhooks should save the secret in that same sitting. On the server it belongs in the `ANTHROPIC_WEBHOOK_SIGNING_KEY` environment variable, where the SDK's `client.beta.webhooks.unwrap()` reads it. Secret rotation is supported from the same Console page, and there is no programmatic endpoint-management API yet.